For a coding bootcamp's final project, a student has built a karaoke queue app whose `add_song` function gets schema-checked arguments from Claude. The assignment asks for a table showing what each service keeps after a request, and one row is still blank.

The app uses strict tool use (`strict: true` on the tool definition), and its data retention is narrow. Prompts are not stored, and neither are Claude's outputs. The only thing cached is the JSON schema, and it is held for up to 24 hours since last use. For this app, that means the description of the `add_song` arguments is cached, while the song requests typed by singers are not stored.

The student should also record the feature's zero data retention (ZDR) eligibility, which is "qualified", along with the caveat that restrictions apply to Covered Models.